**What does one request inside a C# message batch look like?**

*I assumed I'd set `Model` and `MaxTokens` directly on each item in the `Requests` list, but I can't get the shape right. What belongs on an entry?*

Those settings sit one level deeper. In the Anthropic C# SDK, each entry in `BatchCreateParams.Requests` for the Message Batches API has two parts: `CustomID`, a string you choose to label the request, and `Params`, an object that carries the message parameters.

```csharp
new()
{
    CustomID = "req-1",
    Params = new()
    {
        Model = "claude-opus-5-6",
        MaxTokens = 1024,
        Messages = [new UserMessageParam { Content = "Hello" }],
    },
}
```

So the model name, the token limit and the messages all go inside `Params`. The `CustomID`, "req-1" in this case, appears again on the matching result item.